**I'm new to this. Am I right that Calendly's Claude integration has a tool for changing the availability of a particular Event Type, and not only for viewing it?**

You're right. Calendly's listing in the Claude marketplace includes three tools for Event Type availability, and one of them is an update tool:

```
event_types-list_event_type_available_times
event_types-list_event_type_availability_schedule
event_types-update_event_type_availability_schedule
```

Going by the names, the first lists an Event Type's available times, the second lists its availability schedule, and the third updates that schedule. The update tool fits the listing's claim that users can "adjust availability" in conversation with Claude. All three use the `event_types-` prefix, which sets them apart from the user availability tools that begin with `availability-`.